Someone setting up a podcast-transcript editor goes off to approve account linking and lands back in the product unlinked. The developer wants to detect this outcome, match it to the right attempt, and offer a working "Try again" button.

In Claude Platform OAuth linked billing, a beta feature on the Claude API, a refused approval of this kind shows up on the app's redirect URI, the address the browser returns to. The redirect carries `error=access_denied` together with the `state` value that the app supplied, which lets the editor recognize the attempt. No connection between the customer's Claude organization and the app's user profile is made.

For the retry, the app creates a new pushed authorization request and sends the person to approve with it. The "Try again" button should therefore trigger a fresh request.